If a request names a Model Context Protocol (MCP) version that the server has never heard of, or one it recognizes but does not support (an experimental or draft version it decided against implementing, for instance), the server rejects it with code -32022. Over HTTP, specification version 2026-07-28 requires that rejection to carry status `400 Bad Request`. The schema stores the code as `UNSUPPORTED_PROTOCOL_VERSION` and names the response `UnsupportedProtocolVersionError`.